The system-design skill of Anthropic's Engineering plugin, published in the GitHub repository anthropics/knowledge-work-plugins, organizes design work as a framework of five numbered steps. Step 1 is Requirements Gathering, step 2 is High-Level Design, step 3 is Deep Dive, step 4 is Scale and Reliability, and step 5 is Trade-off Analysis. The framework therefore opens with requirements and closes with trade-offs.